**What does a relative path mean to the agent's tools?**

While building a show-notes agent for a podcast network, a developer lists three open questions. Which folder do the tools operate in? What decides which other folders they may open? Who fetches the agent's skills, such as the network's transcript-cleanup bundle?

For a self-hosted worker in Claude Managed Agents (beta), one object answers all three. `AgentToolContext` is the execution context for tool calls. It defines the working directory, it carries the path policy for the file tools (`read`, `write`, `edit`, `glob`, `grep`), and it can download the session's skills, which land in `<workdir>/skills/<name>/`.

`EnvironmentWorker`, the end-to-end helper in the Python, TypeScript and Go SDKs, manages the context automatically. A developer who uses the lower-level session tool runner sets it up personally. In both cases the path policy does not apply to `bash`.